**Q: Scripting plugin installs in Claude Code. Is `-y` the only way to accept the command? I'd like to approve only the one I actually looked at.**

There is a narrower option. Claude Code 2.1.271, dated September 14, 2026, added `--accept-command <sha256>` to both `claude plugin install` and `claude plugin update` as an alternative to `-y`.

The flag accepted exactly the command that a previous `--json` run had displayed. The workflow has two steps: first run the install or update with `--json` and read the command it shows, then run it again with `--accept-command` and the SHA-256 value for that command. Your approval is tied to the command you reviewed.